**Q: Where do `name` and `description` on a session's `memory_store` resource come from on Amazon Bedrock? My `description` is `""` rather than null.**

Both values are copied from the memory store when the session is created. In Claude Managed Agents on Amazon Bedrock (beta), the `BetaManagedAgentsBedrockMemoryStoreResource` object represents a memory store attached to a session. Its `name` is the store's display name at session creation, and its `description` is the store's description at that same moment, so read them as creation-time values.

An empty string in `description` means that the store has no description. The field is a plain string, so test for `""` instead of null. This differs from `instructions` on the same resource, which is null if unset.